**Autonomy, teaching mode or collaborative coding without a custom file**

Users who want Claude Code to work with more autonomy, to act in a teaching mode or to code collaboratively may not need to write and maintain their own file in `.claude/output-styles/`. Anthropic calls these the most common needs and, in "Steering Claude Code" (June 18, 2026), tells users to look first at what already ships. The built-in output styles that meet those needs are named Proactive, Explanatory and Learning.